Kwame, the one technician at a small architecture practice, is preparing a Linux machine to run coding sessions on the firm's own hardware. He has a key on his clipboard and wonders at what point he will be asked for it, and whether it will show on the screen.

Claude Code 2.1.332 changed this step for the self-hosted runner. On macOS and Linux, running the setup command with no arguments now asks for the environment key in the terminal before Claude starts. The key is hidden as it is pasted.

```
claude self-hosted-runner setup
```

Kwame runs that command exactly as shown, waits for the terminal prompt, and pastes the environment key. Not seeing the key on screen is expected, because the command hides it. The change applies to macOS and Linux, and to the command run with no arguments.